Suppose Anthropic adds a new field to Access Transparency events. Proofs from the beta transparency log (Compliance API) will not cover that field until a leaf version, which determines the fields in a log entry, includes it. `workspace_uuid` is in that uncovered position: it is served, but no leaf version contains it. The fields for which verification does establish byte-for-byte identity with what Anthropic committed to the log are the event's leaf fields.